**What is `ant`, and can my Rust app reuse the login I did with it instead of me pasting a key?**

`ant` is Anthropic's command-line tool, and the Anthropic Rust SDK can use its login. Run:

```
ant auth login
```

By default, the command saves your login for the active profile. The SDK's `build` method uses the active profile as the last fallback in its credential search, after the profile named by `ANTHROPIC_PROFILE` and after a workload identity from environment variables.

For the search to run, leave `ANTHROPIC_API_KEY` and `ANTHROPIC_AUTH_TOKEN` unset, set no credential on the builder, and supply no `authorization`, `api-key` or `x-api-key` header through `default_header` or `ANTHROPIC_CUSTOM_HEADERS`.